A trace of a Managed Agents integration can show more than the requests leaving your application. If your code is written with the Python, TypeScript, or Go Anthropic SDK and lets the SDK run tools for a session, each of those tool runs also becomes an OpenTelemetry span. The component being traced is the session tool runner of those three SDKs. Tools that the API runs itself are a different case, and their spans come from API tracing.